**My skill has a PreToolUse hook that returns "allow", but Claude Code's auto mode acts as if it isn't there. Is this a bug?**

It's intended behavior. From Claude Code v2.1.345 on, auto mode (the permission mode where a classifier reviews actions in your place) disregards an `"allow"` that comes from a `PreToolUse` or `PermissionRequest` hook defined inside a skill, a command, or a subagent. Your hook hasn't lost all its power, though. It can still deny a call. There is also an exception for two tools: for `AskUserQuestion` and `ExitPlanMode`, an `"allow"` sent together with `updatedInput` continues to take effect. For every other approval from such a hook, auto mode pays no attention to the `"allow"`.